**Code review: a credential inventory script in Python**

This function came up in review. It summarizes credentials that the Anthropic Python SDK returns from the Claude Tag API, the beta for Claude Enterprise organizations that manages the credentials in a Claude Tag Bundle.

```python
def describe(credential):
    paths = credential.path_prefixes or "every path"
    access = "Claude can only read" if credential.read_only else "full access"
    return f"{credential.id}: {paths}, {access}"
```

**Comment on `paths`.** The `or` treats two different values alike. An empty `path_prefixes` list does match every path. For a read-only credential, though, the API withholds the paths and the field is always `null`, which Python exposes as `None`. The report would claim "every path" when the paths are simply unknown. Ports of this script meet the same absence under other names: `None` in Rust, `nil` in Ruby and Go, and `Optional.empty()` in Java. The paths have to be checked in claude.ai.

**Comment on `access`.** This label is wrong. `read_only` tells you whether this API can modify the credential, and it does not describe Claude's abilities. A credential gets the flag merely for having an `auth.type` outside the four that the API can add (`bearer`, `basic`, `gcp_service_account_key`, `oauth2_jwt_bearer`), as `aws_sigv4` and `oauth2_authorization_code` credentials do.

**Suggested version.**

```python
def describe(credential):
    if credential.read_only:
        return f"{credential.id}: managed in claude.ai, check paths there"
    paths = credential.path_prefixes or "every path"
    return f"{credential.id}: {paths}, editable through the API"
```

**Comment on caching.** The pull request also proposed marking credentials created by our own tooling as permanently editable. That assumption fails, since an edit in claude.ai can make an API-created credential read-only and end API rotation of its secret. Read the flag on each run.